Priya, an equity analyst, covers stocks her fund already owns and several it is only watching. Her reasons for each view are scattered across old emails, and she wants one place where the reasoning stays current.

The thesis-tracker skill is built for this job. It belongs to the equity-research vertical plugin in Anthropic's GitHub repository anthropics/financial-services, at `plugins/vertical-plugins/equity-research/skills/thesis-tracker/SKILL.md`. The skill maintains and updates investment theses, meaning the stated arguments for being long or short a company. It covers both portfolio positions and watchlist names, so Priya's holdings and her candidates get the same treatment. Over time it tracks key data points, catalysts (upcoming events that could prove or disprove a thesis) and thesis milestones. The repository states that nothing in it constitutes investment advice and that outputs are staged for human sign-off.